Peer comparisons in different sectors call for different extra measures. A Financials analysis adds return on equity (ROE), return on assets (ROA) and Efficiency Ratio. A Retail analysis brings in same-store sales and inventory turns, while a Software/SaaS analysis includes annual recurring revenue (ARR), Net Dollar Retention and Rule of 40. This pairing of industries with additional metrics is laid out in the `/comps` comparable company analysis command, found in Anthropic's GitHub repository anthropics/financial-services.